**Will Claude give me something like "80% confident" next to its severity call?**

It shouldn't. The `incident-investigate` skill in Anthropic's claude-tag-oncall plugin tells Claude not to attach a confidence scale or a percentage to severity. Claude instead states the severity as a guess, phrased in the org's own terms, and adds the one fact that would move it up or down. For instance, it might name the team's level and note that evidence of data being corrupted would raise it. The skill does have a vocabulary for certainty (confirmed, probable, possible, unlikely, ruled out), but those words are reserved for the cause of the incident.